**Checking that a new skill actually gets used**

Victor, an organization owner at an agriculture department, has just uploaded a skill for writing inspection summaries. The **Plugins** card lists it, but he wants proof that staff will benefit before he announces it.

After adding a skill or plugin in Claude for Government, the check is done from the member's side:

1. Open Claude Desktop as a member.
2. If the install behavior is **Members choose**, which offers the plugin for members to install themselves, install the plugin that holds the skill. With **Auto-install**, the plugin installs without the member doing anything.
3. Give Claude a task that the skill should match.
4. Confirm that Claude uses the skill.

Victor chose **Members choose**, so he installs the plugin, asks Claude to draft an inspection summary, and confirms that the skill is used.